The field `usage.server_tool_use.code_execution_requests` in a Claude API response tracks usage of the code execution tool. It sits in the `server_tool_use` object, which is nested in `usage` next to the `input_tokens` and `output_tokens` counts. The JSON below reports 105 input tokens, 239 output tokens and one code execution request:

```json
{
  "usage": {
    "input_tokens": 105,
    "output_tokens": 239,
    "server_tool_use": {
      "code_execution_requests": 1
    }
  }
}
```